One person passing as another is a risk when self-hosted Claude Managed Agents rolls back onto stale configuration, and the fix is copying the current `auth.issuers` value into the old files. Sandboxes recovering their former network access is another, avoided by enabling the egress gateway in the old files when it was enabled after the upgrade. The old files also need every credential that changed during or since the upgrade, and they must lose any access, like an allowed host or a group's role, that the new files don't grant.